**Stopping a model change from a Claude Code hook**

To keep a Claude Code session on its current model when someone requests another, have a hook end with exit code 2. Returning a top-level `decision: "block"` in its JSON output cancels the change just the same. Cancelling is one of three options, the others being to request the user's confirmation or to let the change through. The event that offers this control is PreModelSwitch, which fires ahead of a requested switch and needs Claude Code v2.1.251 or newer. A command hook can refuse like this:

```bash
echo 'Opus 4.6 is retired for this project. Use a newer model.' >&2; exit 2
```